**In what order do I do things to get OAuth sign-in working through an MCP tunnel in Claude Enterprise? I keep jumping between steps.**

Work through five stages:

1. Register your own OAuth client with the authorization server (your identity provider), if you need one.
2. Decide how Claude finds the OAuth endpoints. Tunnel OAuth configuration keeps the URLs in a connector setting. Split metadata lists a browser hostname and a tunnel hostname in the metadata documents.
3. Add a tunnel route to the authorization server. Both methods depend on it.
4. Apply the change to the running tunnel stack.
5. Complete the method that you picked, and only that one.

The method-specific work comes last, after the route has been applied.